The `vendor-ai-review` skill in Anthropic's claude-for-legal repository treats contract renewals as leverage points. If the current AI vendor agreement is unfavorable and the vendor won't renegotiate mid-term, the skill tells Claude to document the gaps now and flag them for the renewal. It also provides the wording for procurement: "This renewal should not close without AI addendum addressing [list]," where the list holds the documented gaps.